# `output_config.format` and `output_config.task_budget`

`output_config.format` is the optional Claude API field that specifies Claude's output format for structured outputs. Its value is an object with `type` set to `"json_schema"` and a `schema` that holds the JSON schema of the format. A neighboring optional field, `output_config.task_budget`, configures token budget tracking across contexts. Both belong to `output_config`, a body parameter of the beta `POST /v1/messages/count_tokens` endpoint.

```json
{
  "output_config": {
    "format": {
      "type": "json_schema",
      "schema": {
        "type": "object",
        "properties": {"ticker": {"type": "string"}},
        "required": ["ticker"]
      }
    }
  }
}
```